A Slack channel's Claude Tag routines (its scheduled and run-once tasks) can go on firing without being able to post anything in that channel. It happens when Claude is no longer a member there. Anthropic's side still holds the channel's past sessions, memory, and routines, and Claude resumes with them once someone adds it back. Until then it gives no replies. The command that produces this state is:

```
/remove @Claude
```